A company that sells a contract-drafting assistant to law firms has linked a fresh Google Cloud project to its Anthropic organization and has active storage. Its engineer now wants retained prompts and responses to land in the company's own Cloud Storage bucket, and isn't sure whether to start with Google or with Anthropic.

The feature is Enterprise Frontier Safeguards (EFS) for Claude Models on Google Cloud (Google managed). It is in beta, which Google Cloud calls Preview. Enrollment applies to the project that calls Claude, and Anthropic comes first:

1. In the Verification Portal, open **Enterprise Frontier Safeguards** under **Programs**.
2. Under **Google Cloud projects**, turn on the project. If the project is missing from that list, ask the Anthropic account team.
3. Ask the Anthropic account team to have Google enroll the project in EFS.

The Google enrollment request therefore goes through Anthropic's account team.